**How `"first-wins"` selects a Claude Code managed source**

Under `"first-wins"`, the default of `managedSourcesBehavior`, Claude Code begins with the highest-ranked managed source that delivers a policy key, meaning any settings key other than `wslInheritsWindowsSettings` and `managedSourcesBehavior`. That source isn't always the one selected. Claude Code can move to a lower-ranked source when all of the higher source's policy keys are invalid or set to `{}`. It can also do so when server-managed settings hold only keys that Claude Code doesn't recognize.